**Reviewing a teammate's PR that sets a default on our plugin marketplace "just for the pilot." Anything I should flag?**

Flag that this step can't be fully reversed. In the Claude Enterprise Plugins API, `default_installation_preference` cannot be returned to `null`. A marketplace that has been given a default keeps one permanently, which matches the behavior in claude.ai. After the pilot you can write a different value, but you cannot restore the never-set state.

Also check that the request sends that field and nothing else. It is required, and it is the only updatable field on a marketplace. In the Python SDK the call looks like this:

```python
client = anthropic.Anthropic()

marketplace = client.organization.plugin_marketplaces.update(
    "marketplace_01Lp8uM5qS1yG6tV3aW4kQ7r",
    default_installation_preference="available",
)
```